# Decision guide: page, ping, roll back or pin?

The runner-infra triage reference in Anthropic's anthropics/oncall-kit repository is a fictional worked example about failing CI runners, the machines that execute build jobs. Its escalation rules and correlation table lead to different responses depending on what is observed. Its fixes are worded as proposals, and in the kit a human decides what to do.

**Are all runner classes down, or is queue age blocking every merge?** Either condition is page-severity per `ONCALL.md`.

**Is the cloud provider returning capacity errors for one instance type while the others are fine?** That is usually a stockout: the provider has run out of that machine type, so builds are slow but nothing is broken. Send a business-hours ping and communicate status, describing conditions as overcast, not stormy. The reference's reason is that "paging won't make machines exist." A fallback instance type is proposed only if policy names one.

**Is queue age climbing while the available-runner count looks normal?** Look for a scheduler deploy in the window. If there was one, the usual meaning is a scheduler regression, in which capacity exists but is not being assigned. Propose rolling that deploy back.

**Is one class running out of memory (OOM), and was its image updated in the window?** The new image has probably raised the memory floor. Propose pinning the previous image, and route the issue to the image owner. Expect resolution within one pool-recycle, about 20 minutes. If jobs keep dying on the pinned image, the image was not the cause, and triage goes back to the first checks with the scheduler ruled in.